Progressive disclosure is the approach that agents supporting Agent Skills use to manage context. At startup, the agent loads only two things from each available skill: its `name` and its `description`. That is just enough to judge when a skill might be relevant. Once a user's task matches one of those descriptions, the agent reads that skill's full `SKILL.md` file into context and follows the instructions it contains.